**Grouping connectors and repositories under one name**

When access for Claude in Slack, such as connectors and repositories, is collected into a single named set, that set is called a Bundle in Claude Tag. An admin asking "where has this access been attached?" looks up the Bundle's attachments. Those attachments are readable through the Claude Tag API, a beta available to Claude Enterprise organizations only.